# Three applies in the life of a coordinator agent

This history follows one `anthropic_beta_agent`, a Claude Managed Agents resource that calls a beta API, through three applies with the Anthropic Terraform provider. Only the `multiagent` argument is shown.

**Apply 1 creates the agent, and `version` is 1.** The argument is an object with a single key, the dated type name `multiagent_20261001`. That type lets an agent pass work to subagents, start workflow runs and consult an advisor model, and its settings (`subagents`, `workflows`, `advisor`) nest under the key.

```hcl
multiagent = {
  multiagent_20261001 = {
    subagents = { enabled = { predefined_agents = [
      { agent = { id = anthropic_beta_agent.researcher.id } }
    ] } }
    workflows = { enabled = { predefined_agents = [
      { agent = { id = anthropic_beta_agent.reporter.id } }
    ] } }
  }
}
```

The two lists are shaped alike but answer different questions. The one under `subagents` holds the delegation targets, and the one under `workflows` holds the agents available to a workflow.

**Apply 2 deletes the `workflows` lines.** The author meant to stop workflow runs. It has no such effect: when one of the three settings disappears from the configuration, the agent retains its current value.

**Apply 3 disables workflows explicitly.**

```hcl
workflows = { disabled = {} }
```

`subagents` and `advisor` are switched off the same way. This apply changes the agent, so a new version is published and `version` goes up, as it does for each apply that changes an agent.

**Effect on sessions.** A session that gives just the agent's ID runs the latest version, where workflows are off. A session that names version 1 alongside the ID remains on version 1, where they are still enabled.